# Four mistaken beliefs about thinking in a Claude API tool loop

Each belief below concerns an agent on the Claude API that uses adaptive thinking (`thinking={"type": "adaptive", "display": "summarized"}`) and calls tools. A *turn* means all the requests the agent sends to answer one user question.

**"A short thinking summary means cheap thinking."** With `display` set to `"summarized"`, thinking blocks carry readable text, but that text isn't a cost report. The cost appears only in the usage figures, so sum the output tokens and the thinking tokens over every request in the turn.

**"Thinking is a separate quantity on top of output, and it counts once."** Both halves are wrong. Thinking tokens sit inside the output total of the response that produced them. Afterward, that thinking travels with the conversation and counts as input on later requests.

**"The first content block is always thinking."** A response can consist of a tool call with no thinking ahead of it. In Anthropic's illustrative inventory transcript, whose code requests `claude-opus-5-6`, the second question is answered first with a bare `tool_use` block. Code that branches on `block.type` (`"thinking"`, `"tool_use"`, `"text"`) and stores `response.content` in full behaves correctly either way and needs no special branch.

**"Old messages can be tidied up between questions."** Under preserved thinking, every thinking block is bound to the content that preceded it. Rewording an earlier question or trimming an old tool result changes that content. Treat the history as a log: new entries go on the end, and existing entries stay as they were.